`StringEquals` is the operator on the one condition in the AWS KMS key policy for Claude customer-managed encryption keys (CMEK). It tests `kms:EncryptionContext:anthropic:org_uuid` against an array that holds the Anthropic organization ID:

```json
"Condition": {
  "StringEquals": {
    "kms:EncryptionContext:anthropic:org_uuid": ["<ORGANIZATION_UUID>"]
  }
}
```

The placeholder is replaced by the organization's UUID, written without the `org_` prefix. A policy that leaves this condition out causes verification of the key to fail.